**Q: How does a memory store get into a self-hosted sandbox? Do I have to copy it in and push edits back myself?**

The SDK worker does both jobs. On August 19, 2026, Claude Managed Agents sessions that run in a self-hosted sandbox gained the ability to attach memory stores. The worker downloads every attached store into the sandbox, placing it at that store's `mount_path`. When the agent changes the contents, the worker syncs those changes back to the store.

Check your language before relying on this. The workers named for this download-and-sync behavior were those in the Python, TypeScript, and Go SDKs.